An e-commerce developer, Ingrid, gives her shopping agent several custom tools. One of them, `read_reviews`, returns customer comments full of unrelated links. She wants links from all her other tools to stay openable while the review links are ignored.

The web fetch tool `web_fetch_20250910` in the Claude API's beta Messages endpoint handles this through `url_sources`, which controls where fetchable URLs come from. Its keys `client_tool_results` and `server_tool_results` each take one of four variants:

- `{"type": "all"}`: every result contributes.
- `{"type": "none"}`: no result contributes.
- `{"type": "only", "tools": [...]}`: only the named tools' results contribute.
- `{"type": "except", "tools": [...]}`: every result but the named tools' contributes.

Ingrid's case calls for `except`:

```json
{
  "type": "web_fetch_20250910",
  "name": "web_fetch",
  "url_sources": {
    "client_tool_results": {
      "type": "except",
      "tools": [{"type": "tool_reference", "name": "read_reviews"}]
    }
  }
}
```